A customer may ask whether zero data retention (ZDR) now applies to their Claude requests through your product. Say yes only when all of these are true: ZDR access is on, you've recorded that the customer is eligible, you've marked them as eligible, and their traffic has been moved. The order of the last two steps is fixed once access is on, with the eligibility mark on the user profile first and the move to the ZDR workspace second.